A frontend developer's Claude Code plugin should create a test file and update an existing component. She wrote one check expecting to see both filenames plus the test's code, and it fails even though Claude did the work.

Her grader in `claude plugin eval` (Claude Code v2.1.269 or later) used `files` as its `target`, the key for `regex` graders; `llm` graders call it `focus`. That value is only the list of paths Claude created during the run, one per line. It leaves out their contents, files that a scaffold script created, and files Claude only modified, such as her component.

It does work for confirming the new path:

```markdown
---
type: regex
pattern: Button\.test\.tsx
target: files
---
```

To inspect contents, she needs a separate grader with `{ source: file, path: <path> }`.